OpenID Connect's `prompt=select_account` and `login_hint` parameters don't steer account selection in Linked billing, the beta Claude API feature through which a customer's Claude organization pays for an app's usage. The approval page on `auth.claude.com` works with whichever Claude account the browser is signed in to, whether or not the app sends these parameters. The organizations that it offers are that account's Claude organizations and no others.